Monthly API credits, the Claude API credits included with Claude Max, Ultra and Team plans, follow two rules about spending and time. For the usage they cover, they are spent before any credits that the linked Claude Console organization has purchased. Any that remain unused expire at the end of each billing cycle. Claude Code and the Claude apps are among the usage that these credits do not cover.